**Q: I exposed a docs MCP server through my tunnel. How do I hook it up, both for an agent and for direct Messages API calls?**

Use its tunnel hostname in both cases. With an MCP tunnel on Claude Platform (research preview), each Model Context Protocol server you expose gets a hostname under your tunnel domain, for example:

```
docs.<your-tunnel-domain>
```

For an agent, attach that hostname in the Claude Console. For the Messages API, pass it through the MCP connector. When a request arrives, the tunnel's proxy, Anthropic's routing component in your network, reads the hostname to pick the upstream server. It also validates that upstream IPs fall within an allowed range.